**Display titles of custom skills must be unique**

The display title of a custom skill is the human-readable name passed as `display_name` to `client.skills.create` in the Anthropic Python SDK. Custom skills cannot have duplicate display titles. The Claude Cookbook custom Skills tutorial, published October 15, 2025, warns about the consequence: re-running code that creates skills can conflict with skills left over from a previous session. The upload below conflicts if a skill titled "Financial Ratio Analyzer" already exists.

```python
skill = client.skills.create(
    display_name="Financial Ratio Analyzer",
    files=files_from_dir(skill_path)
)
```